Kenji became an Owner of his publishing house's Claude organization last week. An editor asks him to pull in the latest version of the house style plugin, and the handover notes say only "refresh it in settings." His screen doesn't match his predecessor's screenshots either.

The action he needs is **Re-sync**, which makes claude.ai organization settings read the default branch of a plugin marketplace, the repository listing the organization's plugins. On a Team or Enterprise plan, the steps are:

1. Go to **Organization settings > Plugins & skills > Marketplaces**. If the organization settings list **Policy** as its own page, open **Marketplaces** instead.
2. Open the menu in the marketplace's row.
3. Select **Re-sync**, or **Check for updates** if the menu shows that label instead.

If **You synced recently** appears, he waits the number of seconds given and selects the action again.